An auction house's cataloguing assistant on Claude Mythos 5.2 had a date in its system prompt and another in a tool description. The developer removes both and prepares to ship the cleaned-up versions to every conversation at once, including the ones appraisers have open.

That rollout would repeat the problem it fixes. Preserved thinking on the Claude API ties each `thinking` block to the `system` prompt, the `tools` and the messages before it. A fix that changes `system`, `tools` or the opening message is an edit too, so reasoning in open conversations would be dropped or their requests would fail.

Apart from some exceptions, a running conversation keeps the `system`, `tools` and opening message of its last successful request. Store those and replay them. The cleaned-up prompt applies at a deliberate boundary: a new conversation, a user-invoked reset, or a post-compaction request that sends no thinking blocks.